**Fixing customers after a default workspace was archived too soon**

*Old default workspace is archived, refreshes are paused. How do I get Linked billing customers' tokens working again?*

Start by choosing a new default workspace, the workspace where requests with customers' own access tokens run, on the app's **Client authentication** tab in the Claude Console. In the Linked billing beta, the next step depends on the customer:

* **Had a refresh token:** Link them again by following the "Link a customer again" guide. Don't try a refresh, since it ends the connection once the new workspace is chosen.
* **Had no refresh token:** They stay linked, so have them approve again. Send them through the same approval as the first time, with their existing user profile and without unlinking them.